"You at the front" is one of five roles for dividing research work with an AI in the Claude Academy course AI Fluency for Scientists (beta). In this role the scientist frames the question and decides what matters. The AI helps carry out what follows: it searches the literature, plans the analysis, runs the analysis, interprets the results and drafts the write-up. The scientist remains accountable for the work.